Yuki is adding two features to a Zoom app for an events agency: sending notices from the app, and reading the values a user has in custom fields.

Each has an operation in the Zoom Marketplace API. The Zoom plugin in Anthropic's `knowledge-work-plugins` repository lists both under the App tag:

```
POST /app/notifications               Sendappnotifications
GET  /marketplace/app/custom_fields   getCustomFieldValues
```

`Sendappnotifications` sends app notifications. `getCustomFieldValues` gets a user's custom field values.

The paths are easy to mistype because they follow different patterns. The notifications path starts with `/app` and has no `/marketplace` prefix. The custom fields path uses the singular `/marketplace/app/`, not `/marketplace/apps/`. With the base URL added, Yuki's notification request goes to `https://api.zoom.us/v2/app/notifications`, and her lookup goes to `https://api.zoom.us/v2/marketplace/app/custom_fields`.